A DevOps engineer is staring at a confusing deploy rejection and is about to write "pipeline broken" in the incident thread. The deploy-rollout triage reference in Anthropic's On-Call Kit offers a distinction that makes the report more useful: "Enforcement layers fail closed, enrichment layers fail open." The reference's own example of enforcement is an admission or policy layer rejecting what it used to accept after an org-wide change. It adds that fail-closed layers produce the most misleading errors in the chain, and so the responder should name which dependency degraded. Rather than blaming the whole pipeline, the engineer should identify the specific layer and dependency behind the rejection. For a policy rejection, the reference's correlation table says to read the admission log for the named policy and route the exact rejection line to the policy owner.